Two applies, not one, are what keep deployments alive while they move between agents in the Anthropic Terraform provider, since destroying an agent permanently archives its deployments. Leave the old agent's block in place at first, with its deletion protection off, and declare the new agent beside it. In that same first apply, change every deployment's `agent` argument to the new agent, plus `version` where one is set. Delete the old agent's block and apply again only once that first run has succeeded.